**Q: An API token that our agent depends on is about to be replaced. In Claude Managed Agents, do I have to throw away the credential store and build a fresh one?**

No. The credential store in Claude Managed Agents is called a vault, and rotating a credential is one of the operations that vaults support. The operations include creating the vault, adding credentials to it, rotating those credentials, refreshing OAuth credentials, and archiving the vault. For your token swap, rotation is the operation to reach for. When you sketch the system, treat vaults as a building block of their own: the architecture consists of agents, sessions, environments and vaults, and vaults are the piece that holds credentials.